A plant manager at a small make-to-order shop wants help with the paperwork around production: pricing jobs, writing up quality escapes, working out why a machine stopped and getting the morning figures out. Before trying anything, she also wants to know who supports it.

Claude for Manufacturing, a plugin in the anthropics/claude-plugins-official GitHub repository, covers that work with twelve skills. They handle quoting make-to-order jobs, writing nonconformances and 8Ds, diagnosing breakdowns and reporting the morning numbers. She installs it from the Claude plugin directory and says "set us up" to start onboarding.

On support, the README is explicit. The plugin is a reference implementation that is not actively maintained or monitored and does not accept contributions. Issues and pull requests may not receive a response, and the project is provided AS IS, without warranty.